**Q: Our agent mixes MCP tools with the built-in ones and a few custom tools. Which of those can run while it keeps chatting, and what happens to timeouts?**

With async tools enabled in a Claude Managed Agents session (beta, select models), all three kinds qualify. Calls to built-in tools, MCP tools and custom tools can each run while the agent continues with other work or answers messages.

Time limits do not go away. Each call keeps its time limit even though the agent is no longer held up by it. The exception is a call that runs as an MCP Task. Note that the exception is for calls that run as MCP Tasks, not for MCP tools in general.